**`user_profile_not_billable` for an ineligible organization**

`403 user_profile_not_billable` can mean that the customer's Claude organization isn't eligible for linked billing, the Claude Platform beta feature that bills Claude API requests to a linked customer. An eligible organization must pay Anthropic directly. Some organizations billed through a cloud marketplace are able to link anyway, and every request that you then bill to them gets this error. The organization's status isn't visible from your side, so ask the customer how their organization pays for its Claude API usage.